**How do I exclude Claude Desktop (3P) from Windows Error Reporting?**

For Claude Desktop on third-party (3P), run this command in an elevated PowerShell window:

```powershell
reg add "HKLM\SOFTWARE\Microsoft\Windows\Windows Error Reporting\ExcludedApplications" /v claude.exe /t REG_DWORD /d 1 /f /reg:64
```

It prints `The operation completed successfully.` For a fleet, have your device management tool write the same value to the 64-bit registry view instead.

The exclusion has two limits. It names `claude.exe`, so helper programs with other file names aren't covered. And if you've set up the `LocalDumps` registry key, Windows still saves crash dumps to the folder that key specifies.